**`WebFetch(domain:example.com)` and `WebFetch(domain:*.example.com)`**

These two Claude Code permission rules cover different hostnames. `WebFetch(domain:example.com)` matches requests to `example.com` only. `WebFetch(domain:*.example.com)` matches any subdomain at any depth, such as `api.example.com` or `a.b.example.com`, but it doesn't match `example.com` itself. The wildcard form needs Claude Code v2.1.172 or later to match fetches. A domain and its subdomains together require both rules:

```text
WebFetch(domain:example.com)
WebFetch(domain:*.example.com)
```